A C++ consultant cares only about when his client's app enters or leaves a Zoom call, and he wonders what else his event class should declare. In the Windows Meeting SDK authentication guide of the Zoom plugin for Claude (anthropics/knowledge-work-plugins), the listener that implements `IMeetingServiceEvent` does its work in `onMeetingStatusChanged` and overrides seven more callbacks with empty bodies. An eighth, `onAppSignalPanelUpdated`, sits inside `#if defined(WIN32)`.

```cpp
void onMeetingStatisticsWarningNotification(StatisticsWarningType type) override {}
void onMeetingParameterNotification(const MeetingParameter* param) override {}
void onSuspendParticipantsActivities() override {}
void onAICompanionActiveChangeNotice(bool active) override {}
void onMeetingTopicChanged(const zchar_t* topic) override {}
void onMeetingFullToWatchLiveStream(const zchar_t* url) override {}
void onUserNetworkStatusChanged(MeetingComponentType type, ConnectionQuality quality,
                                unsigned int userId, bool uplink) override {}
#if defined(WIN32)
void onAppSignalPanelUpdated(IMeetingAppSignalHandler* handler) override {}
#endif
```

He can copy these stubs into his class as they are and register it on the meeting service with `SetEvent`.